`low` effort on Claude Opus 4.8 suits latency-sensitive workloads, but it can lead to shallow reasoning on complex problems. Effort is the parameter that trades intelligence for speed and cost, and raising it is the usual fix. If latency requires staying at `low`, add targeted guidance to the prompt instead:

```text
This task involves multistep reasoning. Think carefully through the problem before responding.
```